A separate identity for every AI coworker, combined with apps and data shared with the people on the team, is the arrangement described for the Ambiguous workspace. Under it, the human members and the AI coworkers use the same apps and operate on the same data. This description comes from the Claude marketplace listing for the Ambiguous plugin, which presents the product as a workspace for human-AI collaboration.